**Claude Sonnet and Claude Haiku through a Google Cloud project**

Claude Sonnet comes in four versions on Claude Models on Google Cloud (Anthropic managed), and Claude Haiku comes in two:

* Claude Sonnet 5.6: `claude-sonnet-5-6`
* Claude Sonnet 5.5: `claude-sonnet-5-5`
* Claude Sonnet 5: `claude-sonnet-5`
* Claude Sonnet 4.6: `claude-sonnet-4-6`
* Claude Haiku 5.5: `claude-haiku-5-5`
* Claude Haiku 4.5: `claude-haiku-4-5-20251001`

These are the Claude API's own IDs, and the Haiku 4.5 entry is the only one of the six that ends in a date.